"Can view" and "Can edit" are the two permission levels for members of a shared Claude project, which is a classic project shared on a Team or Enterprise plan. "Can view" members see the project's contents, knowledge and instructions and can chat within the project, but they cannot edit it. "Can edit" members can modify project instructions and knowledge, update member settings, add project tags on Enterprise plans, and actively contribute to the project.